"Once someone approves the login, how does the browser get back to us?" asks a junior engineer at a stock-photo library. The library wants customers to use Claude accounts both on its website and from its connector, and the two have separate return addresses.

In signing in with Claude, currently in beta, that return address is the OAuth app's **Redirect URI**. It is the address that the browser returns to after sign-in, located either in your product or on your connector's authorization server.

The creation form in the Claude Console takes one redirect URI, so the engineer enters the website's address there. Because the connector uses a different one, he then opens the same app's **Settings** tab, adds the connector's address, and clicks **Save changes**. A product and connector that share one address need no such step.